**Is there any point of no return when linking a Google Cloud Storage bucket to Claude workspaces?**

Yes, and it comes at the assignment step. With Enterprise Frontier Safeguards (EFS, in beta), a bucket that has passed its test or been activated must still be assigned to each workspace that should use it. You do that on the workspace's Data retention page in the Claude Console, or through the Admin API with `POST /v1/organizations/workspaces/{workspace_id}`.

After the first successful save, create or attach, you can't delete the storage destination (External Storage in the API, Anthropic's record of your bucket). No other Anthropic organization can then use that bucket for customer-owned storage. Check first that you're in the organization whose workspaces will use the bucket, or that your key or token belongs to it.